Three secrets sit in the password vault of a pet-insurance quoting tool, none of them labeled. A new hire must pick one for a job that removes departed colleagues from the company's Anthropic organization.

That job calls the Admin API (`/v1/organizations/*`), where two kinds of API key work on most endpoints. The first is an Admin API key, recognizable by its `sk-ant-admin` prefix; organization admins create these in the Claude Console. The second is an organization-scoped API key linked to a user or a service account. A key scoped to one workspace fails everywhere there except `GET /v1/organizations/me`.

He looks for the `sk-ant-admin` prefix, or asks an admin which key is organization-scoped, and places it in `ANTHROPIC_API_KEY`, where the default SDK client and the `ant` CLI find it. "Most" excludes the endpoints for service accounts, federation issuers and federation rules, which need an `org:admin` OAuth token.